Deletion of a Claude Tag Bundle credential withdraws the access that the credential gave Claude to an outside service, and it takes effect within about a minute. Bundles hold these credentials so that Claude can work with services from Slack. The Claude Tag API (beta, Claude Enterprise organizations only) deletes any credential that isn't read-only, and there is no undo. Adding the same credential again later depends on your own copy of the secret.